Three cents, fifteen cents and sixteen cents per chart bought scores of 68.7, 62.5 and 49 in Anthropic's chart-reading measurements at `low` effort. In that order, the models were Claude Opus 5.5 (about $0.03 USD), Claude Fable 5.1 ($0.15 USD) and Claude Opus 5 ($0.16 USD). Run alone at its default effort, `high`, on October 7, 2026, Fable 5.1 scored 82, 79 and 79, a mean of 80.0. The benchmark was Chartography on Claude Managed Agents, where runs varied by up to 10 points.